A video editor's upload script works on the studio's Linux server but breaks on her Mac when it measures the file. The resumable-upload example in the google-drive-api skill of Anthropic's claude-tag-plugins avoids this with `wc -c`, which is portable across GNU and BSD/macOS, whereas `stat -c %s` is GNU-only.

```bash
SIZE=$(wc -c < demo.mp4 | tr -d ' ')
```

The size goes into the `X-Upload-Content-Length` header of the `POST` that starts a Google Drive API v3 resumable upload. With that response stored in `RESP`, the example extracts the session URI, the address for the content, from the `Location` header:

```bash
SESSION_URI=$(printf '%s' "$RESP" | grep -i '^location:' | tr -d '\r' | awk '{print $2}')

if [ -z "$SESSION_URI" ]; then printf '%s\n' "$RESP" >&2; else
  curl -sS -X PUT "${SESSION_URI}" -H "Content-Type: video/mp4" --data-binary "@demo.mp4"
fi
```

A missing `Location` header means the session was not created, so the script prints the error and stops instead of sending the `PUT`.